**Fifteen-minute audit: two Console pages, one project, one laptop**

Run this audit before you build a Google Cloud Storage bucket to hold Sealed Safety Data for Enterprise Frontier Safeguards (EFS). EFS is in beta, and the feature being prepared is customer-owned storage. Steps 1 and 2 apply to Claude Platform.

1. **Open the Programs page in the Claude Console.** An organization that has access to EFS sees it listed there with a **Configure** button.
2. **Open the Data retention page and select Organization at the top.** Find **Connect storage** and try to select **Google Cloud Storage**. If the choice can't be selected, stop here and contact your Anthropic account team. Do so before you start part 1 of the setup, the check of your Google Cloud organization policies.
3. **List the automation that acts on the candidate project.** Look for anything that removes custom roles, grants, or buckets. The project qualifies only when no automation does so.
4. **Look up your roles on that project.** Project Owner is enough for this step. Without it, confirm that you hold every one of `roles/iam.roleAdmin`, `roles/cloudkms.admin`, `roles/serviceusage.serviceUsageAdmin`, and `roles/storage.admin`. A missing role means the requirement isn't met.
5. **Check the tools on your machine.** The Google Cloud CLI has to be installed, and Terraform has to be version 1.9 or later.

Record the result of each step. A failure in step 2 goes to Anthropic, while failures in steps 3 to 5 are fixed on your side, by your cloud administrators or on your own machine.